`get_audit_report`, one of the current audit tools on the TestDino MCP server, also serves to browse or retrieve previously submitted TestDino audits. The `testdino-audit` skill tells Claude to call it with one of two actions for this:

```text
action: "list"
action: "get"
```

The legacy `test_audit` tool accepts the same two actions for the same purpose when it is the only audit tool available.